A product manager named Grace linked her work services to Claude in the browser weeks ago. She now wants to try Claude Code in the terminal, and she expects to spend an afternoon wiring each service up a second time.

The repeat work isn't needed. Connectors that Grace added at claude.ai/customize/connectors load automatically in the Claude Code CLI when she signs in with the same claude.ai account. They are one of the ways Claude Code connects to MCP (Model Context Protocol) servers, which supply tools beyond the built-in set.

The condition is the account: the connectors load for the claude.ai account they were added under, so she signs in to the CLI with that one. Any further service she wants can be added at the same address, and it loads in the CLI on the same terms.